**Q: We ran earlier Claude models at `xhigh` effort, and I've always assumed the lower settings mean poor output. Surely we have to stay at `xhigh` after moving to Claude Fable 5?**

That assumption doesn't carry over. Effort is the setting that balances intelligence, latency, and cost, and Claude Fable 5 still performs well at its lower levels. Those lower levels often beat what prior models achieved at `xhigh`.

Two situations call for turning effort down. One is a task that finishes successfully but takes more time than it should. The other is wanting a faster, more interactive style of working with the model. On Claude Fable 5, `high` is the default to use for most tasks, `medium` or `low` fits routine work, and `xhigh` is for the workloads most sensitive to capability.